**Q: Hi! Our Maven project needs to reach Claude on Microsoft Foundry. What goes in the `pom.xml`, and what do I change in code?**

Add the Foundry add-on of the Anthropic Java SDK, `com.anthropic:anthropic-java-foundry`, and keep your existing `anthropic-java` dependency at the matching version:

```xml
<dependency>
    <groupId>com.anthropic</groupId>
    <artifactId>anthropic-java-foundry</artifactId>
    <version>3.27.0</version>
</dependency>
```

That artifact supplies `FoundryBackend`, the SDK's platform-specific `Backend` for Foundry. You can obtain one in two ways, `FoundryBackend.fromEnv()` or `FoundryBackend.builder()`. In code, the change is to pass it to `.backend()` when you build the client:

```java
AnthropicClient client = AnthropicOkHttpClient.builder()
    .backend(FoundryBackend.fromEnv())
    .build();
```